Priya maintains a logistics agent that asks a stronger model for a second opinion on hard routing decisions. She wants to read those opinions in her logs and has spent an hour searching her agent configuration for a switch that controls whether they appear.

Her agent runs on Claude Managed Agents (beta header `managed-agents-2026-04-01`) with an advisor, a more capable model named in the `multiagent` roster as `{"type": "advisor", "model": ...}` that the working model consults mid-turn. Whether a developer can read a consultation is a property of the advisor model itself. Anthropic sets it through the same policy that governs the Messages API advisor tool. If that policy withholds the output of Priya's chosen advisor model, she receives `[{"type": "redacted"}]` placeholder blocks instead of text. Her working model still reads the advice in full, and the policy can change without any API change.